Marta, an analyst at a retail chain, keeps searching her notes for an API key to paste into a curl command. She has the gcloud command-line tool on her laptop and wants to reach Claude through Google Cloud's Google-managed endpoint.

What that request carries is a bearer token, an access token sent in the `Authorization` header. Anthropic's Messages API example for Google Cloud (Google managed) gets it from gcloud application-default credentials:

```bash
-H "Authorization: Bearer $(gcloud auth application-default print-access-token)"
```

The shell runs `gcloud auth application-default print-access-token` inside `$( )` and places its output after the word `Bearer`, which is why the header uses double quotes. Marta adds this line to her call to the `aiplatform.googleapis.com` URL ending in `claude-opus-5-5:rawPredict`. The example has no `api-key` header; that one appears in the Microsoft Foundry request.